**Decision Guide: Checking Consent Boilerplate Against the Governing Rules**

The consent template in the `/written-consent` skill (corporate-legal plugin, Anthropic's claude-for-legal repository) contains fixed language about who signs and how. Step 4 of the same skill has Claude research the written-consent requirements of the company's state of incorporation, found in the plugin's CLAUDE.md, before drafting. Reading the two together gives four checks.

**Who must sign?** Below its title and date, the template recites that the undersigned constitute all members of the board or committee and adopt the resolutions by written consent in lieu of a meeting. It invokes the relevant section of the state's General Corporation Law or the applicable operating agreement. The matching research question is whether the state requires unanimity for a board consent or allows a lower threshold.

**How may they sign?** The template's closing clause reads:

```
This Written Consent may be executed in one or more counterparts, each of
which shall be deemed an original and all of which together shall constitute
one and the same instrument. Electronic signatures shall be deemed original
signatures for all purposes.
```

One signature block follows for each required director or committee member, showing name, title if applicable, and date. Claude is to confirm which forms the state treats as valid among wet ink, electronic signatures and counterparts.

**Is anyone owed notice?** Determine whether non-signatory directors must be notified and on what timing. If the document is a stockholder consent, ask the same about non-signatory stockholders.

**Do the company's own documents change the answer?** A charter or bylaws may override a state default. They might raise the signature threshold, set a different notice window, or restrict which actions can be taken by consent at all.